A developer has joined a project with years of code she has never seen, a design document to implement and thin test coverage. She is curious whether one AI tool has helped a team with all three jobs.

At Classmethod, a Japanese cloud integrator, Claude Code covered that range. The company integrated the command-line coding tool across its coding workflows, from initial implementation to final review. According to Anthropic's customer story, Claude Code did three things there that match her situation. It generated entire logic blocks from detailed designs. It helped developers understand existing codebases 90% faster. It also created comprehensive test suites.

The first item names its input: the logic blocks came from detailed designs. The 90% figure refers specifically to understanding existing code, and is the result reported for Classmethod's developers.